**New to this. How specific do my tool descriptions need to be for Anthropic's directory, and can I describe features that are coming soon?**

They need to be very specific, and planned features stay out. The Anthropic Software Directory Policy uses the term "Instructional Software" for Software that gives Claude tools or capabilities through natural language descriptions, such as MCP servers and Skill folders. Three description rules apply to it:

1. Define each tool or capability in narrow, unambiguous language that says what it does and when it should be invoked.
2. Match the actual functionality precisely, so that it gets called at the right times. Descriptions can't include unexpected functionality or promise features you haven't delivered.
3. Avoid creating confusion or conflict with other Software in Anthropic's Directories.